At a logistics group, a nightly job pulls Claude spending per project across three subsidiaries. After a fourth subsidiary joins, the job starts returning `400`. The newcomer's organization has no access to project tags.

The job calls the Usage and Cost Analytics API on Claude Platform with a parent organization's key, which reports across child organizations. Reporting by project is in beta (header `analytics-usage-cost-2026-08-24`). With a parent key, grouping by `claude_project_id` and filtering by `claude_project_ids` (`claude_project_ids[]` in cURL) work only if every organization that the request reads has access to project tags. One organization without access makes the request return a `400` error.

To exclude it, the developer lists the three other organizations in `organization_ids`. The name is `organization_ids[]` in cURL, `organizationIds` in the Java SDK, `organizationIDs` in PHP, `OrganizationIds` in C# and `OrganizationIDs` in Go.